**Q: Can I add up the /plugins rows, including third-party, to get total skill usage?**

No, that total would miss things. Skill use that is recorded without any plugin appears in no row of `GET /v1/organizations/analytics/plugins`, the Claude API's beta plugin usage endpoint. The `third-party` row doesn't catch it either: that bucket exists only for plugin activity whose plugin name wasn't provided, and a skill with no plugin attached doesn't fit that description.

Outside the sessions that the Claude desktop app runs, the uncounted use can include skills enabled on a member's account. For tracking skill use, query the analytics `/skills` endpoint, and keep `/plugins` for questions about plugins.